Lena, a graduate student, returns to Claude Code conversations after long gaps. Her homemade script guesses how long she was away and how large the conversation is from file dates and sizes.

Claude Code v2.1.251 or later gives both numbers to a `SessionStart` hook, the handler that runs when a session starts or resumes. They arrive in the hook's JSON input when `source` is `"resume"` or `"fork"` and the transcript holds at least one response from Claude:

* `seconds_since_last_response` is the wall-clock time, in seconds, since the last response in the resumed transcript.
* `context_tokens` is the number of tokens that the first request of the resumed session re-sends as its prompt.

```json
{
  "seconds_since_last_response": 5400,
  "context_tokens": 182340
}
```

In this excerpt the last response came 90 minutes ago, and the first request re-sends 182,340 tokens.